An operations analyst preparing briefings for a field team finds that four lists of related companies stretch far down the page, while the suggested questions are easy to overlook.

The Sales/BD (business development) template in the S&P Global plugin's tear-sheet skill has a formatting note for each problem. For Key Relationships, it suggests considering a two-column layout, with Customers and Vendors on the left and Partners and Competitors on the right. This saves vertical space while keeping visible the descriptors, the short notes that explain what each relationship means.

For Conversation Starters, the suggested opening questions, the template says to use indented block-style bullets. It calls these questions the payoff of the document and says they should stand out visually. The two-column layout is offered as an option to consider, whereas the bullet style is a direct instruction.